**What happens to advisor output after a response**

Guidance that a stronger Claude model gives to a faster executor model comes back to the caller as part of the API response, and once that response is delivered nothing is kept on the server. The feature producing this guidance, the Claude API's beta advisor tool, is listed as eligible for ZDR, short for zero data retention, subject to the restrictions that apply to Covered Models.